A gym owner called Rafael wants to see membership income at 3% growth in place of 5%. In his old workbook the rate is typed inside dozens of formulas, so he has to hunt through each one.

The `xlsx` skill in the Excel demo of Anthropic's claude-agent-sdk-demos repository tells Claude to build financial models differently. All assumptions, such as growth rates, margins and multiples, go in separate assumption cells, and formulas use cell references in place of hardcoded values. The skill's example is to write this:

```
=B5*(1+$B$6)
```

instead of this:

```
=B5*1.05
```

The second formula buries the 5% growth inside the calculation. The first reads the rate from cell B6. With a model laid out that way, Rafael changes the one assumption cell, and every formula that refers to it uses the new rate.